Levels 3 and 4 are the two lowest threat levels that asset-comps, a skill in Anthropic's anthropics/life-sciences repository, assigns to competitors of the subject asset (the drug being analyzed). Level 3 is for awareness and gets brief coverage; it includes Phase I programs not on the same target and early adjacent mechanism programs. Level 4 is catalog only, listed with minimal research. It holds preclinical programs other than same-target ones, and withdrawn or failed programs, except that a failure bearing directly on the subject asset places the program at Level 2.